**A shared link with the timeline missing**

Lena, a wedding planner, shared a Claude chat containing a timeline diagram with a client. The client opened it on a phone app and said the diagram wasn't there.

The diagram is a custom visual, a beta feature in which Claude builds charts and diagrams inline in its response. When a Claude chat is shared, its custom visuals render for the recipient on web and desktop only, and the recipient must be logged in to view them. Lena should ask her client to log in and open the link on web or desktop.

Had she made the timeline in Cowork, a link would not work at all: Cowork sessions run locally, so their visuals don't render for others via a share link. Another route is Copy as image, which gives her a static snapshot to paste into a message.